Four needs beyond basic Zoom chat messaging each have a dedicated example in the Zoom plugin for Claude. Connecting a large language model such as Claude or GPT maps to `examples/llm-integration.md`. Alerts built from cron plus incoming webhooks map to `examples/scheduled-alerts.md`. Keeping conversation state points to `examples/database-integration.md`, and complex user interactions point to `examples/multi-step-workflows.md`. Together these form the advanced integration list of the `build-zoom-team-chat-app` skill.